**Nothing recorded, or recorded for a month**

An administrator reviewing transcripts of on-machine Claude sessions through Anthropic's Compliance API may meet two departures from the normal 6-year storage. In the first, a local session leaves no transcript in the API at all, which is what happens when zero data retention (ZDR) is in effect for it. In the second, only local sessions from Claude Code and Cowork appear and each transcript is kept for 30 days, which is the behavior for organizations with HIPAA readiness enabled.